**We keep revising our agent, and I'd love to know which revision an old deployment run actually used. Is that recorded anywhere?**

Yes, in the run's `agent` field. The beta List Deployment Runs endpoint on the Claude API (`GET /v1/deployment_runs`) returns Managed Agents deployment run objects, and each one has an `agent` object with three members: the agent's `id`, a `type` of `"agent"`, and a numeric `version`.

```json
{
  "id": "agent_011CZkYqphY8vELVzwCUpqiQ",
  "type": "agent",
  "version": 1
}
```

This object is a snapshot of the agent at the time the run fired. It is always fully resolved, because deployments pin both an agent and a version. Read `version` as an integer (int32) rather than a string.